The `dpa-review` skill belongs to the privacy-legal plugin in Anthropic's claude-for-legal GitHub repository, and it reviews a Data Processing Agreement (DPA) against a team's DPA playbook. One of its instructions concerns personal data that crosses borders. If the DPA contemplates cross-border data transfers, the skill tells Claude to research the currently operative transfer mechanism requirements for the applicable corridor or corridors. A corridor here means an origin and destination pair of jurisdictions between which the data moves.